**Q: Security posture via the Compliance API. Scope?**

Among the Compliance API scopes, it is `read:compliance_org_data`, selected on an Enterprise Admin API key. The Compliance API must be on, or the scope does nothing.

Security posture is one of several things this scope opens. It also reads effective settings and organization metadata, meaning names, types, roles, and groups. Beyond the Compliance API's own records, the key can call every Plugins API `GET` endpoint and every Connectors API `GET` endpoint, the latter being in beta. Members' chats, files, and session transcripts fall under a different scope, `read:compliance_user_data`.